**`current_value` and `previous_value` in parent organization setting updates**

`current_value` and `previous_value` are fields of each entry in the `updates` array of a `parent_organization_settings_updated` activity, which the Claude API returns from `GET /v1/compliance/activities`. `current_value` is the setting's value immediately after the change, and `previous_value` is its value immediately before. For the entry of type `name`, which records a change to the parent organization's name, both fields are strings. An example entry with made-up names:

```json
{
  "type": "name",
  "current_value": "Example Group",
  "previous_value": "Example Holdings"
}
```